# How to finish a PKCE bootstrap setup in Claude Desktop

A bootstrap server is an HTTPS endpoint you host that returns each user's Claude Desktop configuration as JSON. In the separate identity provider mode, the app signs users in through your OIDC provider using an OAuth authorization-code grant with PKCE. These steps take you from the redirect URI to an exported profile.

1. **Register the redirect URI.**
   - Microsoft Entra ID: add `http://127.0.0.1/callback` under **Mobile and desktop applications**. Entra allows any local port, so leave the Redirect port field empty.
   - Okta: on a **Native** application, register a URI with a fixed port, such as `http://127.0.0.1:53180/callback`, and enter the same port in the Redirect port field.
   - Any other OIDC provider: register `http://127.0.0.1/callback`, and fill in the port only if the provider enforces an exact-port match.
2. **Use `127.0.0.1`, not `localhost`.** By default the app sends `http://127.0.0.1:<port>/callback`. For a provider that accepts only `localhost`, set the `redirectHost` field of `bootstrapOidc` to `localhost` and register `http://localhost/callback`, or `http://localhost:<port>/callback` if you set a redirect port.
3. **Test.** In the configuration window's **Source** section, fill in the **Bootstrap config URL** card and click **Sign in**, which tests the values you typed. After you authenticate, the card lists the keys your server supplied.
4. **Export.** Click **Export** and pick the format your MDM (device management system) expects, such as `.mobileconfig` or `.reg`. An ADMX template carries no values, so with ADMX you type them into your management console.

This sign-in covers the configuration fetch. Inference authentication is independent of it and depends on what your response provisions: gateway SSO, Google Cloud's Agent Platform, Amazon Bedrock, Microsoft Foundry, Claude Platform on AWS, or Claude Models on Google Cloud (Anthropic managed).